**The "Organization policy" line in `/status` and `claude doctor`**

"Organization policy" is a line in Claude Code's `/status` and `claude doctor` output that says why the organization's policy could not be loaded, for example because a proxy is not passing the endpoint through. Version 2.1.261 (September 4, 2026) added it. That release also changed the message for a Claude apps gateway 403 on the managed settings load, at startup or after `/login`: it now says Claude Code may not be enabled for the organization, instead of advising a new sign-in.